**Why a new Code tab session ignored the last model choice**

A user of Claude Desktop's Code tab may start a new local session and see it open on a different model from the one they chose last time. An administrator's managed `model` setting can cause this: when the user is able to select that model, it takes priority over their previous pick. Choosing a different model for the session remains possible. The sign to look for in the model picker is the label **Set by admin** beside the model's name.